**Coming from Python, where I inspect tool results before Claude gets them. What's the C# tool runner equivalent?**

The beta tool runner in Anthropic's C# SDK has no hook for examining a result ahead of sending. You can still control what an error says: throw `BetaToolError` within the tool body. The runner turns it into a `tool_result` with `is_error: true`, carrying the content you gave it. The catch block is also where to log the failure. This is the `Run` property of a `BetaRunnableTool`, with `CallExternalWeatherService` as your own method:

```csharp
Run = async (toolUse, cancellationToken) =>
{
    try
    {
        return await CallExternalWeatherService(
            toolUse.Input["location"].GetString()!,
            cancellationToken
        );
    }
    catch (HttpRequestException ex)
    {
        throw new BetaToolError($"Weather service unavailable: {ex.Message}");
    }
},
```